**Sample replies in is-this-a-problem**

The `is-this-a-problem` skill in the product-legal plugin of Anthropic's claude-for-legal repository includes sample Slack replies covering its three verdicts: ✅ Fine, ⚠️ for something needing a look, and 🛑 Hold. In the ⚠️ sample, PIA stands for privacy impact assessment.

```
✅ Fine — adding an analytics event is an FYI here as long as it's covered by
the existing privacy policy categories. This one is.
```

```
⚠️ Needs a PIA — new data collection for [category]. Usually takes a day.
Want me to kick it off?
```

```
🛑 Hold — "train on customer data" triggers a bunch of things. What did the
customer agreement say about data use? Let's pull it before anyone promises
this to the customer.
```